**Reading a tag value and amount from a report row**

When a Usage and Cost Analytics API row has the `group` below, it reports cost for the value `CC-4410` of the tag `cost_code`, with the amount expressed in cents:

```json
{ "tags": { "claude_apps": { "cost_code": "CC-4410" } } }
```

Each value that has usage or cost gets its own row, and usage without a value gets one additional row. That response shape comes from grouping by `tags.claude_apps[<key>]` with your tag key in the brackets, the beta report with chat and session tags for eligible Claude Enterprise organizations.